**Q: New to this. My MCP client has no token yet, so how is it supposed to find out where to log in? What did SEP-985 describe as the first step?**

It starts by simply trying. In the flow from Model Context Protocol (MCP) proposal SEP-985 (2025-07-16), the client sends its MCP request without a token. If the server replies 401 Unauthorized, the client looks for a WWW-Authenticate response header. When that header is present and includes the `resource_metadata` parameter, the client extracts the URL and sends a GET to it. What comes back is the protected resource metadata, which carries the authorization server URL. Without that parameter, the client falls back to `/.well-known/oauth-protected-resource`. SEP-985 is Final and kept as history, so rely on the current MCP specification and changelog for binding requirements.